Lena, a QA engineer, wrote a shell script that calls `mcp-inspector --cli` a dozen times in a row against one Model Context Protocol (MCP) server. Every line reconnects from scratch, and the part of her test that starts a task and follows it afterwards does not fit, because each command ends before the next begins.

That is how the MCP Inspector CLI is designed: one run connects, invokes the single request named with `--method`, prints the result and exits. For several commands against the same server, or for a flow that spans one session, such as tasks, subscriptions or elicitation, the better fit is the mcpdo connection client. mcpdo connects once and keeps the connection open between commands. Lena moves the session-long flow to mcpdo and keeps the Inspector CLI for standalone checks such as `--method tools/list`.